**Decision Guide: Using Linked Billing in Tines 3B**

Tines 3B is a Claude-powered enterprise AI platform listed on the Claude Marketplace on claude.com. Organizations use it to build, deploy and operationalize AI software securely, with enterprise-wide visibility and control. It supports linked billing, a feature in beta under which Anthropic bills the customer for the Claude usage that takes place in Tines 3B. The questions below help determine whether the arrangement fits.

**1. Does Anthropic bill your Claude Platform organization directly?**
This is the condition for linking. If the answer is yes, you can link that organization in Tines 3B. Once it is linked, Anthropic bills you for the Claude usage there.

**2. How do you want to pay for that usage?**
Two options are available. You can use an existing Anthropic commitment, or you can pay as you go.

**3. Are you planning to pay with credits?**
Some credits can't be used with linked billing, so do not assume that every credit you hold will apply.

**4. Have you accounted for the Tines 3B subscription?**
Linked billing concerns Claude usage. Any subscription that Tines 3B charges is billed separately from what Anthropic bills you.

**5. Are you comfortable with a beta feature?**
Linked billing in Tines 3B is labeled beta.